A schema, a description and a say in timing are what a developer provides when offering Claude something like a flight search tool. The schema is specified for the tool, the description is written to be effective, and the developer can control when Claude calls the tool. On Claude Platform, these three activities in tool use go by one name: defining tools.